**`examples/support-desk/example-run/` in single-agent-loop-kit**

The directory `examples/support-desk/example-run/` in Anthropic's GitHub repository `anthropics/single-agent-loop-kit` holds a real run of the kit's runbook. The run was made on the support desk of Tamberwick Home, a made-up retailer whose example system is a router plus six subagents. It records a baseline and the first fold, in which the returns subagent was folded into the main agent. The records are kept so that users can see what the kit's output looks like before spending anything. They should be read only after a user's own audit, since the plan inside gives away the verdicts.